**Credentials hidden by default in the Claude Code Bash sandbox**

Claude Code's Bash sandbox, where the operating system limits the shell commands Claude runs, has a default list of credential locations, such as `~/.aws`, that it hides from sandboxed commands. The hiding applies on macOS, Linux, and WSL2, and it extends to sandboxed commands on self-hosted runners. It requires Claude Code v2.1.341 or later. Some Claude Desktop sessions are an exception and leave these locations readable.